**Running code once for a whole batch of tool calls**

Sometimes an agent should receive a set of conventions one time after all the tool calls in a batch have resolved, and before the model is called again. The Claude Agent SDK has a hook event, meaning a point where it calls your callback function, that fires at that moment and only once for each batch. Its name is `PostToolBatch`, and it is limited to the TypeScript SDK.